**Q: Zoom REST API token rejected. What do I check, and in what order?**

A: The Token + Scope Playbook, a troubleshooting file in the partner-built Zoom plugin in Anthropic's knowledge-work-plugins repository, lays out five steps for diagnosing token failures:

1. Identify the OAuth app type: Server-to-Server OAuth or User OAuth.
2. Verify the rules for the `me` keyword, which appears in paths such as `users/me/...`.
3. Confirm that the token's scopes match the endpoint you are calling.
4. Check token expiry and refresh.
5. Confirm which account and app the token belongs to.

App type is the first step, and the playbook calls the wrong app type the number one cause of a token that works on one endpoint and fails on another.